**Viewing requests to raise a spend limit, in Go**

Requests to increase an organization's spend limit have their own path, /v1/organizations/spend_limit_increase_requests, although the Anthropic Go SDK nests them under `SpendLimits`. A GET on that path gives a `*pagination.PageCursor[anthropic.BetaSpendLimitIncreaseRequest]` and corresponds to the beta method `client.Beta.Organization.SpendLimits.IncreaseRequests.List`, whose query type is `anthropic.BetaOrganizationSpendLimitIncreaseRequestListParams`. A GET with /{spend_limit_increase_request_id} appended gives a single `*anthropic.BetaSpendLimitIncreaseRequest`, fetched by passing the ID string to the beta method `client.Beta.Organization.SpendLimits.IncreaseRequests.Get`.

```go
var query anthropic.BetaOrganizationSpendLimitIncreaseRequestListParams
requests, err := client.Beta.Organization.SpendLimits.IncreaseRequests.List(ctx, query)

request, err := client.Beta.Organization.SpendLimits.IncreaseRequests.Get(ctx, requestID)
```